**Worked example: a solo trademark attorney sets up ip-legal**

Consider a lawyer who practices alone and handles only trademark work. She installs the IP Counsel plugin (ip-legal) from Anthropic's claude-for-legal repository and runs its cold-start interview, which writes a practice profile for the plugin's other skills to use.

Asked for her practice setting, she chooses "Solo / small firm (no hierarchy)." The cold-start-interview skill tells Claude not to ask her "who signs off on a C&D" (a cease-and-desist letter). It asks instead "when do you call in outside counsel or a colleague for a second opinion." Her approval table will show consult triggers, with approvals mapped to "consult" and no internal approval levels.

Her answer is recorded on a `**Practice setting:**` line in the `## Company profile` section, and the approval matrix in her enforcement posture is shaped to match. Because hers is a private-practice setting, matter workspaces are switched on: `## Matter workspaces` → `Enabled: ✓`. An in-house user would have them left off.

In Part 1 she picks trademark alone. The areas a user picks determine which skills are enabled, so /clearance and /cd light up for her, and the patent, copyright and OSS interviews are skipped entirely. Choosing patent would have enabled /fto and /infringe, copyright would have enabled /takedown, and open source would have enabled /oss.

One follow-up asks roughly how much IP work lands on her desk in a typical month, for example clearance requests or enforcement matters. Her figure goes into the profile as context and is not a gate. It affects the cadence of the ip-renewal-watcher agent but leaves the posture questions unchanged.